A dashboard that shows whether Claude is on in each Slack channel needs the settings in effect after the channel, workspace and Slack defaults are combined, with a non-null `enabled` and `guest_policy` every time. The Claude Tag API (beta, Claude Enterprise organizations only) returns them from every `GET` request for channels or workspaces, provided that the query parameter `include_inherited` is `true` (`includeInherited` in Java and PHP, `IncludeInherited` in C# and Go). The dashboard should resend a request that fails with `503`, which means that a level couldn't be read.